A maker of industrial routers is prototyping a firmware-audit assistant. The company has been verified through one of Anthropic's verification programs, which Claude Mythos 5.2 requires, and the prototype calls the Claude API with `claude-mythos-5-2`. Production has to run through Amazon Bedrock, so a developer is listing what changes.

Two settings go on the list. The first is the endpoint: Amazon Bedrock offers Claude Mythos 5.2 through `bedrock-runtime` and no other endpoint. The second is how the model is named. Amazon Bedrock takes an inference profile ID in place of the Claude API model ID, for example:

```
global.anthropic.claude-mythos-5-2
```

The access rule stays the same across platforms. On Amazon Bedrock, as on the Claude API, Claude Mythos 5.2 is available only to verified organizations, for instance those verified through the Cyber Verification Program.